A coding agent has a huge tool list, sessions that run very long, and hard steps that need a second model's input. Before replacing his own workarounds, the developer checks what each built-in option leaves on Anthropic's servers.

Three Claude Messages API features line up with those needs, and all share one rating: eligible for zero data retention (ZDR, Legacy and Enterprise Frontier Safeguards), not eligible for HIPAA readiness.

- **Tool search tool** (`tool_search`): Anthropic runs it server-side. The tool definitions in the request are searched in memory per call, and nothing is stored after the response.
- **Threshold compaction** (`context_management`): server-side compaction results are returned and round-tripped statelessly through the API response.
- **Advisor tool** (`advisor`): the advisor model's output comes back in the API response, with nothing stored server-side afterward.

The lack of storage does not make them HIPAA eligible, since ZDR eligibility and HIPAA coverage are decided separately.